`--profile directory` is a flag of the Claude Code shell command `claude plugin validate`, available in v2.1.305 or later. It fails the run when the checks against Anthropic's directory find a problem that would get a plugin submission refused. Those checks are a subset of what the directory itself runs.

```bash
claude plugin validate ./my-plugin --profile directory
```

When one of these checks fails, the exit code is `1` and the verdict line starts with `Validation failed (--profile directory`.